**Questions and answers on Tribe AI's approach to customers**

The answers below summarize what Tribe AI's leaders said in Anthropic's customer case study.

**Who are Tribe AI's customers?**
They include some of the largest companies in the world, in regulated fields like legal, insurance, healthcare and financial services. Tribe itself is a software startup in North America, and it builds AI products and agents for them.

**Why was the company started?**
CEO Jaclyn Rice Nelson pointed to a gap. AI technology was coming out of companies like Anthropic, and she wanted enterprises to be able not just to use it but to get value from it. She asks each customer whether a company rebuilt today with every AI capability would run the way the current one does, and she said they always answer no.

**What does Tribe say it sells?**
"We're not here to sell AI. We're here to sell outcomes," said CTO Pooja Brown. She contrasted Tribe with the many companies that take little pieces and automate them with Claude. Tribe's goal is to change the whole development lifecycle, from the minute a meeting finishes to shipping its outcome to production.

**What does that leave for people?**
Brown's view is that arguments over monolith versus microservices, two ways of structuring software, are gone and are now Claude's problem. People contribute judgment, experience and a grasp of the real problem they are trying to solve.

**Does each new account begin from scratch?**
Not according to Brown. Tribe arrives with the patterns, tooling and lessons from everything it has already built, so it is "already starting from 60" instead of zero.